**Two limits of 200 on Claude Tag plugins**

Plugins are one of five kinds of content in a Claude Tag Bundle. The other four are instructions, repositories, credentials, and domain entries. The Claude Tag API (beta, available to Claude Enterprise organizations only) can edit these contents for many Bundles, although some Bundles accept content changes only in claude.ai.

The number 200 governs plugins twice, at different moments.

The first limit is checked when a plugin list is written. An update that adds a plugin, meaning one that the Bundle doesn't already hold, can carry at most 200 distinct IDs in `plugin_ids`. With more, the API returns `400` with `plugin_limit_exceeded`. The check concerns additions only, so a list above 200 entries can be returned as it was read or returned with entries removed.

The second limit applies when a session loads plugins. A session loads at most 200 plugins, counted across all of its Bundles together, and at that point it loads no more. Staying under the first limit therefore doesn't guarantee staying under the second. Two Bundles with 150 different plugins each are both within the request limit, yet a session that draws on both can't load all 300.

Trimming a list is the obvious way to get below either number, but it carries a risk. Some Claude organizations have restricted changes and can't add repositories, plugins, credentials, or domain entries to a Bundle through the API. Such an organization might be unable to add back a plugin that it removed. Your Anthropic account team can tell you what your organization is able to change.